**Two documents about suggested fixes**

Before letting an automated job suggest security fixes on her open-source library's pull requests, Anjali has two questions. Which document is the contract for what the patch work produces? And where is it written what the researcher for a patch gets asked?

The Claude Security plugin's `ci-review` skill, which is the scan that the plugin's GitHub Action runs, names a separate file for each question. PATCH SPEC is labelled "the patch products contract", and it answers the first. PATCH REVIEW BRIEF is labelled "what a patch's researcher is asked", and it answers the second. The skill lists them like this:

```
- [PATCH SPEC (the patch products contract)](${CLAUDE_PLUGIN_ROOT}/skills/claude-security/specs/patch-spec.md)
- [PATCH REVIEW BRIEF (what a patch's researcher is asked)](${CLAUDE_PLUGIN_ROOT}/skills/claude-security/specs/patch-review-brief.md)
```

Anjali will find `patch-spec.md` and `patch-review-brief.md` side by side in the `specs` folder of the `claude-security` skill. Both paths are substituted at invocation and are to be used verbatim.